**Briefing: the Claude Code team's "What We Shipped" webinar**

Anthropic has a webinar titled "What We Shipped: Feature Updates, Tips, and Live Q&A with the Claude Code Team." It is listed as available on demand on claude.com. Anthropic describes it as a monthly look at two subjects: what the team has shipped, and how to get the most out of Claude Code.

Three speakers are featured. Adam Wolff and Thariq Shihpar are both listed with Claude Code at Anthropic, and Kacie Jenkins is listed with Claude Code Marketing at Anthropic.

The program has three parts, which match the three items in the webinar's title.

1. **Feature updates.** The team walks through new Claude Code features and improvements that shipped recently. Anthropic says the walkthrough includes context on why the team built them and how to adopt them.
2. **Tips.** The speakers share practical tips and tutorials, which the team characterizes as "the workflows we actually use day to day."
3. **Live Q&A.** Attendees are invited to bring their questions and get answers directly from the people building Claude Code.

The team's invitation summarizes the agenda in one sentence: "We'll walk through the latest features, share tips from our own workflows, and answer your questions live."